**The `--region` flag of `aws bedrock list-inference-profiles`**

`aws bedrock list-inference-profiles` answers for one AWS region at a time, the one named in `--region`. Its output gives the inference profile IDs callable on Amazon Bedrock from there. An inference profile ID is a routing prefix, a period and a base model ID, as in `global.anthropic.claude-opus-5-6` for Claude Opus 5.6.

```bash
aws bedrock list-inference-profiles --region us-west-2
```

Here `us-west-2` is only an example value, so substitute the region from which your code calls Claude.